Beatriz's Java chatbot prototype has two flaws: it forgets what the user said a moment ago, and it never touches the search server she configured. She has been gluing old messages onto each prompt by hand.

The Spring AI Brave Search example for the Model Context Protocol (MCP) handles both when it builds its `ChatClient`:

```java
var chatClient = chatClientBuilder
    .defaultSystem("You are useful assistant, expert in AI and Java.")
    .defaultTools(SyncMcpToolCallbackProvider.builder().mcpClients(mcpSyncClients).build())
    .defaultAdvisors(MessageChatMemoryAdvisor.builder(MessageWindowChatMemory.builder().build()).build())
    .build();
```

The `defaultSystem` call sets the system text. The `defaultTools` call supplies MCP tools through a `SyncMcpToolCallbackProvider` built from `mcpSyncClients`. The `defaultAdvisors` call adds a `MessageChatMemoryAdvisor` backed by `MessageWindowChatMemory`, which maintains the conversation memory. With this wiring, the Claude-powered chatbot can search when needed and remember context from earlier messages.